**Q:** Need 1M tokens of context on a tight budget. Fable 5.2, Opus 5.6, Sonnet 5.6, or Haiku 5.5: which is cheapest?

**A:** Claude Haiku 5.5. All four models offer a 1M token context window and 128K max output on the synchronous Messages API, so capacity doesn't separate them. Base prices per million tokens (MTok), input / output, do:

- Claude Fable 5.2: $8 / $40
- Claude Opus 5.6: $4 / $20
- Claude Sonnet 5.6: $2 / $10
- Claude Haiku 5.5: from $0.10 / $0.50

The lowest Haiku rate covers prompts up to 100,000 tokens. If you fill more of the window than that, Claude Haiku 5.5 costs $0.50 / $2.50 per MTok, which is still below the other three base prices.